People, automated services, cloud principals, and bare API keys can all be credited with Claude requests, and the beta Usage and Cost Analytics API covers them with one dimension. Users and service accounts are two kinds. AWS or Google Cloud principals appear as federated cloud identities for organizations that access Claude through their cloud platform. The key is credited when no such identity stands behind the request. The dimension is `actor`: in a report grouped by it, check the object's `type` to tell the kinds apart, and expect `null` where no identity can be assigned.